**Prepare the destination before the key exists**

Tomás is a sysadmin at a small agency. The last time he generated a credential, it sat on his clipboard while he searched for the file it belonged in. Now he has to swap the key for the proxy that his Claude Code runners connect to, and he wants no repeat.

Replacing the key of Claude Code's self-hosted Agent Proxy starts with preparation. Before Tomás issues the new Agent Proxy key, he has the command or script that writes it ready, and he confirms where it writes the key.

On a Linux VM, the key goes into the existing key file. Tomás starts the key script in his own terminal first, and then issues the key and pastes it when asked:

```bash
sudo -u agent-proxy bash /usr/local/sbin/save-agent-proxy-key
```

In Kubernetes, the destination is a new Secret.